`default_inference_geo` and `allowed_inference_geos` are paired workspace settings on Claude Platform. The first names the geography used when a Messages API request omits `inference_geo`, the parameter that selects where the model runs. The second lists every geography the workspace may use, and the default has to be a member of that list. A request can override the default with another allowed geo, but naming one outside the list produces a 400 error.